**Q: My reviewer always asks "why those weights?" and I never have a crisp answer. Does Anthropic's initiating-coverage skill show how to explain them?**

It does, through a worked example in the Task 3 valuation workflow of the anthropics/financial-services repository. The figures are made up, and each valuation method's weight carries a short reason. Discounted cash flow (DCF) analysis gets 50% for high confidence in projections. Trading comps receive 40% on the strength of a robust peer set. Precedent transactions get 10% because M&A is unlikely in the near term. Those three weights fall within the workflow's typical ranges of 40-60% for DCF, 25-40% for trading comps and 10-25% for precedent transactions.